**Q: Last step check, please. I removed a session volume to clear a full disk on self-hosted Claude Managed Agents (Docker Compose). Bring the stack up and I'm finished?**

Restart PostgreSQL first, and there's follow-up afterward. Prepare the terminal: unset `ANTHROPIC_BASE_URL`, `ANTHROPIC_API_KEY` and `ANTHROPIC_AUTH_TOKEN`, list every file in `COMPOSE_FILE` if you use extra Compose files, and export `COMPOSE_PROJECT_NAME` for a custom project name. Then, from the Compose directory:

```bash
docker compose restart postgres
docker compose up -d
```

If an agent's command is what filled the disk, that command can run again. Interrupt its session immediately, and then free more disk space so that the disk doesn't fill a second time.